The account-use question in Anthropic's Verification Portal records whether an AWS account or a Google Cloud project is for **Internal use** (work for you or your team) or **Customer use** (a product or service used by people outside your business). The portal can ask it during linking. Once you have answered, changing the answer later requires Anthropic support.